**A developer tidying up a large batch job asks:** "My agent in Claude Managed Agents (beta) kicked off a dynamic workflow run over a few hundred documents. Some of the run's threads are clearly finished with their piece. Can I archive those now to keep the thread list short?"

**Expert reply:** Not yet. Threads that belong to a workflow run stay unarchivable for as long as that run is open, whether or not an individual thread has gone quiet. Wait until the run is no longer open before you archive them. The restriction is specific to workflow runs. Any other thread in a multiagent session, such as an ordinary subagent the coordinator delegated to, can be archived once it is idle.